How much saving can a hotel-booking chatbot team promise management from automated tuning in Claude Code? Anthropic's tau2-bench retail measurements of the Claude API skill, all on earlier models, help set expectations.

The cache breakpoints produced by `/claude-api cost-optimize` cut cost per task, and the pass rate fell by less than the spread of identical runs. Two searches of the kind `/claude-api hillclimb` performs then diverged. One started from Claude Opus 5 and found Claude Sonnet 5 at `low` effort 61% cheaper within 2 points. That result stayed inside the preset band by a fraction of a task and ended below the search's stricter floor. Effort and model changes produced the savings; prompt edits brought no durable gain. The second search, started from the lower-cost model at default effort, kept nothing.

The team should promise a measurement on its own evaluation, not a percentage.